**Q: New hire, new laptop, first run of Claude Code. If "wait for server settings" is itself delivered as a server setting, how can it apply on that very first launch?**

Deliver it locally. To block startup the first time a developer runs Claude Code, before any server-managed settings have arrived, put the key in an MDM (device management) profile or in the managed settings file, `managed-settings.json`:

```json
{
  "forceRemoteSettingsRefresh": true
}
```

Precedence won't cancel it out later. Claude Code honors a `true` for `forceRemoteSettingsRefresh` from any admin-controlled managed source, even one that isn't the highest-priority source. With the key on, CLI startup waits for freshly fetched server-managed settings and exits if the fetch fails. The `claude auth` subcommands are exempt, and sessions that don't fetch server-managed settings start without waiting.